An organization that wants its trusted Coursera catalog to be reachable while people are talking with Claude can use an integration built for that purpose. It works by connecting Claude to the organization's learning content. This integration is the Coursera connector, which appears in the Claude marketplace on claude.com under the tagline "Transform your prompts into active skill-building."